`allowed-tools` is the frontmatter field in which a Claude Code plugin command pre-allows Model Context Protocol (MCP) tools by listing their full names:

```markdown
---
allowed-tools: [
  "mcp__plugin_asana_asana__asana_create_task",
  "mcp__plugin_asana_asana__asana_search_tasks"
]
---
```

The field also accepts a wildcard such as `"mcp__plugin_asana_asana__*"`. The plugin-dev mcp-integration skill says to use wildcards sparingly, and its best practice is to pre-allow specific tools, not wildcards, for security.